**Stopping Terraform when a credential acts in the wrong Claude workspace**

With the Anthropic Terraform provider on the Claude API, the credential determines the workspace. To have a run fail when that workspace isn't the intended one, copy the ID from Workspaces in the Claude Console and add the optional `workspace_id` argument:

```hcl
provider "anthropic" {
  organization_id = "00000000-0000-0000-0000-000000000000"
  workspace_id    = "wrkspc_00000000000000000000000"
}
```

A mismatch then produces an error. The argument is only a check, except with an organization-scoped personal or service account key, which uses it to choose the workspace.